**Is there something like a `setup rotate-token` subcommand for MCP tunnels? I only know `init` and `renew-cert`.**

Those two are the documented subcommands, and rotation is handled by `init`. The `--token-version` flag is a change-detection string: when a re-run of `setup init` sees a value different from the previous one, it rotates the tunnel token. The flag has no default. Both the Helm chart and the Compose example begin at `1`, so a first rotation under Compose could pass `2`:

```bash
docker compose run --rm setup init --output=dir:/path --token-version=2
```

This assumes `API_URL` and the Workload Identity Federation variables are set for the command, and that `dir:/path` is your existing output directory. MCP tunnels on Claude Platform are in research preview.